`scope` and `period` on the `anthropic_beta_spend_limit` resource of the Anthropic Terraform provider cannot be updated in place. Changing either one replaces the resource, and Terraform deletes the old spend limit before it creates the new one. If the create step fails, for example because the API refuses the new `period` value, neither limit is in place until the next successful apply.